**Reading one memory by ID from a Bedrock memory store in Go**

When a program already knows a memory's ID and wants that one memory from a Bedrock memory store, the endpoint is `GET /v1/memory_stores/{memory_store_id}/memories/{memory_id}`. In anthropic-sdk-go, the Go SDK from Anthropic, the beta method that issues this request is `client.Beta.Bedrock.MemoryStores.Memories.Get`. The string after `ctx` is the memory ID, followed by an `anthropic.BetaBedrockMemoryStoreMemoryGetParams` value. The memory comes back as an `*anthropic.BetaManagedAgentsMemory`, paired with an error.

```go
// params is an anthropic.BetaBedrockMemoryStoreMemoryGetParams
memory, err := client.Beta.Bedrock.MemoryStores.Memories.Get(ctx, memoryID, params)
```